**Q: I assumed that deleting a user's account takes their Security posture attestations with it. Is that how it works?**

That assumption is wrong. An attestation on the Security posture page in claude.ai records how the organization stands on a security control, and it outlasts the account that made it. When the account of the person who attested is deleted, Anthropic keeps the attestation's fields (the control, value, and dates) without that person's account. The comment, meaning the written answer saved with the attestation, is kept as well. The Activity Feed can also hold a separate record of who attested, and deleting the account does not delete that record. The feed's record never includes the comment.